The `resized_size` helper is a Python function that computes the dimensions to which Claude resizes an image before padding it. It serves developers who cannot pre-resize, for example because the image comes from an upstream system they can't modify. Given the uploaded width and height, it recovers the size Claude processed, and returned coordinates can then be normalized or mapped onto the original.

```python
import math

def resized_size(width, height, max_edge=1568, max_tokens=1568):
    # Standard tier defaults; high-resolution tier: 2576 and 4784
    def fits(w, h):
        cols, rows = math.ceil(w / 28), math.ceil(h / 28)
        return (cols * 28 <= max_edge and rows * 28 <= max_edge
                and cols * rows <= max_tokens)

    if fits(width, height):
        return (width, height)
    if height > width:
        h, w = resized_size(height, width, max_edge, max_tokens)
        return (w, h)
    ratio = width / height
    lo, hi = 1, width
    while lo + 1 < hi:
        mid = (lo + hi) // 2
        if fits(mid, max(round(mid / ratio), 1)):
            lo = mid
        else:
            hi = mid
    return (lo, max(round(lo / ratio), 1))
```